`monitor_members` is the sub-path through which the Zoom Phone API manages the members of a monitoring group. GET on it lists the members (`listMembers`) and POST adds members (`addMembers`). DELETE removes all monitors or monitored members from the group (`removeMembers`). These three operations are part of the Monitoring Groups tag in the Zoom plugin's Phone endpoint inventory, kept in Anthropic's knowledge-work-plugins repository.

```
GET    /phone/monitoring_groups/{monitoringGroupId}/monitor_members
POST   /phone/monitoring_groups/{monitoringGroupId}/monitor_members
DELETE /phone/monitoring_groups/{monitoringGroupId}/monitor_members
```